A slash command that seems to be missing in Claude Code may simply be unavailable for the way the user is authenticated. Starting with version 2.1.84 (March 26, 2026), commands that the current auth setup could not use were hidden, where earlier they had been displayed. Commands affected by this included `/voice`, `/mobile`, `/chrome` and `/upgrade`, among others.